Ngozi's team built a help desk over product manuals stored in mixed formats. Their footnote renderer shows page numbers nicely for some answers and throws errors for others, because it expects every reference to carry a page.

In a Claude Messages API response, each `text` block has a `text` string and a `citations` field, an array (or `null`) of citations supporting that text. The kind of citation depends on the kind of document cited:

- a PDF gives `page_location`
- plain text gives `char_location`
- a content document gives `content_block_location`

The renderer therefore needs to branch on each citation's `type`, and to handle text blocks whose `citations` is `null`. In Python, on the parsed JSON response:

```python
for block in response["content"]:
    if block["type"] == "text":
        for c in block["citations"] or []:
            if c["type"] == "page_location":
                print("PDF page", c["start_page_number"])
```